The baseline scan is the first deep scan that Claude Security, in beta on Claude Enterprise plans, runs on a new project's repositories. Its duration depends on how large those repositories are, ranging from several minutes to hours. Nobody has to keep the page open while it runs. Users who have enabled email notifications for Claude Security get an email once the project's scan completes and has new findings.